**Setting the effort level that new tasks start at**

*Claude Desktop on third-party (3P): how do I make new tasks open on Claude Sonnet 5 at medium effort?*

Use the top-level `defaultModelEffort` key, which sets the starting effort level of the default model. The default model is whichever entry comes first in `inferenceModels`, so place `claude-sonnet-5` there:

```json
{
  "inferenceModels": [
    { "name": "claude-sonnet-5", "maxEffort": "high" },
    { "name": "claude-opus-5", "maxEffort": "high" }
  ],
  "defaultModelEffort": "medium",
  "alwaysStartWithDefaultModel": true
}
```

A user who begins a new task under this configuration finds Claude Sonnet 5 selected at medium effort. Medium is only the starting point: the **Effort** control still offers low and high, because `maxEffort` caps each model at high.